A Claude API request that controls a desktop and carries `anthropic-beta: computer-use-2025-11-24` is using the `computer_20251124` version of the computer use tool. One that carries `anthropic-beta: computer-use-2025-01-24` is using `computer_20250124`. These beta versions predate `computer_toolset_20260801`, which is sent with no beta header. An integration that stays on either older version has to send the matching header on each call, not just the first one.